**Skill and plugin security scanning: default state**

**Skill and plugin security scanning**, the Claude Enterprise setting that checks third-party skills and plugins for malicious content, is on by default for Enterprise organizations that haven't set it. That default applies where scanning is available, which excludes organizations using customer-managed encryption keys (CMEK), zero data retention (ZDR), or HIPAA configurations. An organization that already turned the setting on or off keeps its choice.